**Q: I've shipped a few products before, but this is my first time leaning on AI for most of the code. Besides getting something in front of users, what should I be aiming for while building the MVP?**

Anthropic's Founder's Playbook, a guide to building an AI-native startup, adds two goals for the MVP (minimum viable product) stage. One, which it calls equally important, is moving fast without accruing the type of technical debt that compounds. The other is investing in persistent context from day one, because you collaborate with AI on the codebase session after session. The guide warns that founders who skip specs, architectural decisions and context files such as CLAUDE.md (project-level instructions for Claude Code) hit a predictable wall: every new session requires re-explaining the codebase, and AI-generated changes drift from the original vision.